`href`, `model` and `project_id` are among the chat-level fields that Get chat messages returns next to `chat_messages` in the Claude Compliance API (Claude Enterprise only). This trimmed excerpt of the documented example shows them:

```json
{
  "id": "claude_chat_01H5CWunD7RpVJ5bHa8RCkja",
  "href": "https://claude.ai/chat/abcdef01-2345-6789-abcd-ef0123456789",
  "model": "claude-opus-5-6",
  "project_id": null,
  "tags": { "cost_code": "CC-4410" }
}
```

`href` is the chat's claude.ai URL. The example also includes `name`, `created_at`, `updated_at`, `deleted_at`, `organization_uuid` and a `user` object containing `id` and `email_address`.